After a review, an analyst needs advice that can be acted on. Claude may point to context that stakeholders would want but the analysis lacks, propose a better chart or framing for a key point, flag a caveat or limitation to note, or name a further analysis that would make the conclusions stronger. The instruction to keep such suggestions "specific, actionable" comes from validate-data, a skill in Anthropic's Data Analyst plugin.